`client.messages.count_tokens()`, the Claude API's token counting call, can't count a file that is sent by URL or by file ID. To count a request containing such a file, give the call the file as base64 instead. This restriction applies only to the count. The real request that follows can still send the file by URL or by file ID, so the app doesn't have to change how it delivers files when it asks Claude for an answer.